**I get that legal mandates can take a record outside our customer-managed key. Can safety concerns do that too, with no law requiring it?**

Yes, on a narrow ground: exigent risk of serious harm. Examples include CBRNE weapons development, offensive cyberattacks, and imminent threats of violence. In such a case, Anthropic may preserve specific records under Anthropic-managed encryption rather than under your customer-managed encryption key (CMEK).

This ground is listed separately from the other two, which are a legal requirement to retain records and violations of Section D.4 of the Commercial Terms of Service or equivalent terms. Outside of CSAM screening, preservation needs a human reviewer's explicit decision and follows Anthropic's retention policy for commercial data. Each instance produces a Compliance API Activity Feed event with a reason code.